**A `/triage` command built on `$.model.complete`**

`/triage` is an example command that a Claude Code mod registers and then answers with a model call. A `command.run` hook with the matcher `{ command: 'triage' }` passes `e.args`, the text typed after the command, to `$.model.complete`. Setting `timeoutMs: 15000` makes the call give up after 15 seconds. The hook returns the model's one-word label, or `unknown` when no answer came back.

```javascript
on('command.run', { command: 'triage' }, async ($, e) => {
  const r = await $.model.complete({
    model: 'haiku',
    system: 'Reply with one word: bug, feature, or question.',
    prompt: e.args,
    maxTokens: 20,
    timeoutMs: 15000,
  })
  return { text: 'Label: ' + (r.isAnswered ? r.text.trim() : 'unknown') }
})
```